An operator of electric vehicle chargers has an agent that runs slow diagnostics on several stations together. Each acknowledgment says only "Working on it," and each report says only "Fault found" or "Healthy." The agent also has a tool that aborts a diagnostic by its job number.

Async tools on the Claude API, available on models that support them, work better when the `content` identifies the work. The running result, which is the first `tool_result` with `"status": "running"`, should name the job, because Claude needs that ID to use another tool that accepts one, such as the abort tool.

```json
{
  "type": "tool_result",
  "tool_use_id": "toolu_01",
  "content": "Started job 12. The diagnostic is still running.",
  "status": "running"
}
```

With several calls in progress, each late result (the output sent afterward) should repeat the ID, as in "Job 12: fault found." That can help Claude tell which call an output belongs to.